When to page, who owns each failure, what the agent may write and when handoffs happen are all recorded in one standing policy in the oncall-kit's fictional run1-webshop example from Anthropic. The document runs from scope, incident records and lifecycle through paging policy, severity norms, deploy windows, routing tree and alert-rule proposals, and ends with a read-only guarantee, status and weather report, and handoff and sitreps. Completed at the Interview gate and changed afterward through pull requests, that document is ONCALL.md.